`audit-xls`, from the earnings-reviewer plugin in Anthropic's anthropics/financial-services repository, tests the cash flow statement at model scope. Ending cash on the cash flow statement must equal balance sheet cash in every period, and CFO + CFI + CFF (operating, investing and financing cash flows) must equal the change in cash. D&A (depreciation and amortization) must match the income statement, CapEx must match the PP&E rollforward on the balance sheet, and working capital change signs must match balance sheet movements in AR, AP and inventory.